Up to 600 images or PDF pages fit in one request after a change Anthropic described as "6x more media per request," up from a previous cap of 100. Three places offered the higher limit at announcement: Google Cloud's Vertex AI, Microsoft Foundry, and the Claude Platform natively. The increase was part of the general availability of 1M context for Claude Sonnet 4.6 and Claude Opus 4.6.